A study nurse reviewing a draft protocol finds the visit schedule thin and the eligibility rules short, and she wonders how much detail was meant to be there. The draft was produced with the clinical-trial-protocol skill from the anthropics/healthcare repository, and the quality checks for its Step 2 (Protocol Foundation) set numbers she can count against.

The Schedule of Activities table should be comprehensive, with 20-30 rows and 12-20 columns. The inclusion criteria should be 10-15 detailed items with specific values. The exclusion criteria should be 15-30 detailed items covering all categories, which in the skill's instructions range from prior therapy and active infections to logistical reasons. These checks are to be verified before Step 2 is finalized, so a draft with eight inclusion criteria or a ten-row schedule falls short of the targets.